A maintainer has a freshly submitted Jupyter notebook in front of her and wants a consistent verdict on its quality rather than her own gut feeling. The anthropics/claude-cookbooks GitHub repository, which holds code and guides for developers building with Claude, includes a skill for this job. It is called cookbook-audit, and its instructions live in `.claude/skills/cookbook-audit/SKILL.md`. The file opens with this front matter:

```
---
name: cookbook-audit
description: Audit an Anthropic Cookbook notebook based on a rubric. Use whenever a notebook review or audit is requested.
---
```

Her request for a review is exactly the occasion that description names. The skill has the notebook reviewed against the guidelines and rubrics in `style_guide.md`, and it calls for two results: a score based on the scoring guidelines, and recommendations on improving the cookbook.